**Q: If I only want two flows in v1 of my commerce agent, the scaffold copies just those two, yes?**

No. Each role in `anthropics/commerce-agents` has five flows, and `/scaffold-commerce-agent` copies all five even for a smaller v1. What shrinks is the index: only your subset is indexed, and the others stay copied but unindexed. By default, all five are both copied and indexed.

A flow also stays unindexed when its tools sit on a system that is not wired or is absent. Purchase-research opens with `search_policies`, for instance, and customer-care needs orders and policy content. The plan played back to you lists the unindexed flows with the reason for each.